A script that processes [gone] git branches, meaning local branches already deleted on the remote, needs bare branch names, including for worktree branches that appear with a '+' prefix. One line covers regular and worktree branches alike by removing the first character when it is '+', '*' or a space, then feeding the names to a loop:

```bash
git branch -v | grep '\[gone\]' | sed 's/^[+* ]//' | awk '{print $1}' | while read branch; do
```

This line opens the final step of the `clean_gone` command in the commit-commands plugin, published in anthropics/claude-plugins-official.